**Starting from the environment, then replacing two values**

A Rust program may need the environment's settings for Claude Models on Google Cloud (Anthropic managed) but with a project or workspace chosen in code. Explicit values beat environment variables in these beta clients, so the program calls `.project()` and `.workspace_id()` on `google_cloud::ClientBuilder::from_env()`. A Java program gets the same result by calling `.project()` and `.workspaceId()` on `GoogleCloudBackend.builder().fromEnv()`. C# doesn't use builder methods for this: the values are `Project` and `WorkspaceId`, and they belong to `GoogleCloudClientOptions`.